**Five missteps in authoring Agent Skills, with corrections**

These apply to Agent Skills, the `SKILL.md` instruction files Claude loads for relevant tasks. "Claude A" means the instance that helps you write the Skill.

1. **Documenting first, measuring later.** Long documentation written in advance covers problems you imagined. Create evaluations before extensive documentation so the Skill addresses real ones.

2. **Skipping the no-Skill run.** Without a baseline you have nothing to compare against. The full sequence is to run Claude on representative tasks without a Skill and record its failures or missing context, build three scenarios around those gaps, measure the baseline, write the minimum instructions that pass, and then run, compare and refine.

3. **Guessing at the contents.** Complete a task with Claude A through normal prompting and notice what you keep repeating. In a BigQuery analysis that might be table names, field definitions, query patterns and a filter such as "always exclude test accounts." Ask Claude A to capture that reusable pattern as a Skill.

4. **Accepting the draft untouched.** Check it for explanations Claude doesn't need, such as a definition of win rate, and ask for their removal. Improve the organization too, for instance by placing a table schema in its own reference file.

5. **Being the only user.** Your habits leave gaps that you won't see. Give the Skill to teammates, observe how they use it, ask whether it activates when expected, whether its instructions are clear and what it lacks, and then incorporate what they tell you.